Identity, authorship, links, licensing and keywords are all recorded in one JSON file in the plugin-structure skill's standard Claude Code plugin example (plugin-dev, anthropics/claude-plugins-official). The strings `name`, `version` and `description` come first, and `homepage`, `repository` and `license` are strings too. Two fields have other shapes, an `author` object and a `keywords` array, shown in this excerpt:

```json
{
  "author": {
    "name": "Quality Team",
    "email": "quality@example.com"
  },
  "keywords": ["code-quality", "linting", "testing", "code-review", "automation"]
}
```

The file holding these eight fields for the `code-quality` sample is `.claude-plugin/plugin.json`.